**Q: I handle disclosures from a life-sciences group. Most of the eligibility examples I've seen are about software. Does the invention-intake skill look for anything particular in diagnostics or biotech?**

It does. For biotech and diagnostic inventions, the `/ip-legal:invention-intake` skill in Anthropic's claude-for-legal ip-legal plugin adds two more triggers for a § 101 flag, § 101 being the US test of whether something is an abstract idea, law of nature or natural phenomenon. One is a claim that recites a natural correlation, in the form "if level of X is above Y, patient has Z." The other is a claim that recites a naturally occurring substance, such as an isolated gene or a natural product, without significant human modification.